**Finding out why Claude Code did not apply server-managed settings**

Server-managed settings can be missing from a Claude Code session because loading failed, or because they were never fetched. The reasons for not fetching included running on Bedrock, Vertex or a third-party provider, and setting a custom `ANTHROPIC_BASE_URL`. Version 2.1.248 (August 27, 2026) made both cases visible: a failed load produced a startup warning, and an explanation of either case could be read in the output of `/status` or `/doctor`.